The GitHub issues page at https://github.com/anthropics/claude-code/issues is a resource for people troubleshooting the Claude Code VS Code extension. It serves two purposes: searching the existing issues for a bug, and filing a new one. It exists alongside the extension's built-in **Report a problem** dialog, which is reached from the command menu or with `/bug` and `/feedback` on Claude Code v2.1.229 or later.